A freelance developer plans to run agent jobs for several unrelated clients in one shared setup. Each job gets its own container, so he assumes one client's job cannot touch another's.

With the Cloudflare Containers demo in anthropics/claude-quickstarts, that assumption is wrong. Each container runs `ant beta:worker run`, which has no per-session credential. The Cloudflare Worker therefore passes the environment key, the credential for the whole self-hosted environment, into every container. The agent runs arbitrary bash, so it can read that key, and the key can claim any session's work in the environment.

The containers protect Cloudflare's hosts; they do not protect sessions from each other. The demo's README says to use this variant only when every session in the environment trusts every other. His unrelated clients don't meet that condition.